Leaving the name and type unset still produces correct JSON for most Anthropic-defined tools sent from the Anthropic Go SDK. The reason is the field types: `Name` and `Type` are `constant.*` types that marshal properly from their zero value, which makes `{}` a valid literal. One group falls outside this rule. On the tool-search params, regex and BM25 alike, `Type` is a string enum and needs an explicit value.

```go
Tools: []anthropic.ToolUnionParam{
    {OfBashTool20250124: &anthropic.ToolBash20250124Param{}},
    {OfTextEditor20250728: &anthropic.ToolTextEditor20250728Param{}},
},
```